Two founders of a rental-listing writer disagree: one wants better descriptions from Claude, the other wants a different model. They already have a scored test set and plan to iterate on it.

The `/claude-api hillclimb` workflow, which edits a Claude app and reruns a fixed eval in rounds, settles this before anything else, because the loop behaves differently for each goal. It asks what to optimize, listing the metrics and performance fields that the eval records:

- Raise the headline metric, recommended when the eval is new and the score has obvious room.
- Cut cost per request, holding the headline metric within noise of baseline.
- Cut latency, with the same hold on the headline metric.
- Move to another model and recover the headline metric on it.

The first founder's wish is option one; the second's is option four.